**Q: I came across something called social-content-engine on GitHub. Where does it come from, and is there any list of the ways it tends to go wrong?**

The social-content-engine skill is part of Anthropic's small-business plugin, which is kept in the GitHub repository anthropics/knowledge-work-plugins. Its failure modes are collected in the reference file `reference/gotchas.md`, at `small-business/skills/social-content-engine/reference/gotchas.md`. Each entry there describes one common mistake, explains why it matters, and sets a bad example beside a good one. The mistakes covered include rebuilding the content calendar instead of extending it, writing captions before reading the owner's voice profile, restating a Shopify price from memory, generating a Canva design for an email, and generating designs without a budget plan.